A scheduling app for youth soccer leagues calls the Claude API from a Claude Console organization. One volunteer developer wants a weekly script that saves a history of what happened in the organization, and also wonders whether it could collect coworkers' conversations.

The Compliance API is the tool for reading activity records from code. In a Claude Console organization, the script authenticates with a Console Admin API key, which only admins can create. That key can read activity records only if it was created after the Compliance API was turned on.

Conversations are a different matter. Reading chats and files through the Compliance API applies in Claude Enterprise, the kind of organization for people who use Claude apps such as claude.ai. For the league app's Claude Console organization, the script should be built around activity records.